After an animal shelter's adoption site switched its photo descriptions from Claude Haiku 4.5 to Claude Opus 5.6, input token counts for the same 3840x2160 px pet pictures roughly tripled. No code changed except the model name.

The cause is high-resolution image support, automatic on Claude 4.7 and later models. It keeps more detail, which helps with computer use, screenshot understanding and dense documents, but one image can use up to roughly three times the visual tokens (28×28-pixel patches) that it would on a standard-tier model. A 3840x2160 px photo takes 1,560 tokens on Claude Haiku 4.5 and 4,784 on Claude Opus 5.6.

If describing a dog's coat and pose doesn't call for that fidelity, the developer should downsample the photos before sending them. A 1000x1000 px image costs 1,296 tokens on either tier. Resizing before upload also lowers latency and simplifies workflows that depend on pixel coordinates.